# Decision guide: which scvi-tools installation option to use

The scvi-tools skill in Anthropic's Bio-Research plugin (GitHub repository anthropics/knowledge-work-plugins) describes four ways to install scvi-tools. They appear in `environment_setup.md`, the skill's reference on installation and environment configuration. The choice depends on the environment manager and on the kind of data to be analyzed.

**If Conda is available, start there.** It is the option that the reference recommends. Run `conda create -n scvi-env python=3.10`, then `conda activate scvi-env`, then `pip install scvi-tools`. Common dependencies come from `pip install scanpy leidenalg`.

**If the dataset is large, add GPU acceleration.** The reference recommends it for that case, and its Conda option includes this command for the purpose:

```bash
pip install torch --index-url https://download.pytorch.org/whl/cu118
```

**If only pip is wanted, use a virtual environment.** The activation command differs by operating system, as the comments show.

```bash
python -m venv scvi-env
source scvi-env/bin/activate  # Linux/Mac
# scvi-env\Scripts\activate   # Windows
pip install scvi-tools scanpy
```

**If the work includes spatial analysis, add squidpy.** This option creates its own Python 3.10 Conda environment, named `scvi-spatial`.

```bash
conda create -n scvi-spatial python=3.10
conda activate scvi-spatial
pip install scvi-tools scanpy squidpy
```

**If the data is multiome, add MuData support.** This option is a single command that installs the mudata and muon packages together with scvi-tools.

```bash
pip install scvi-tools mudata muon
```

To tell the options apart quickly, look at the extra packages. The Conda option adds scanpy and leidenalg, the pip option adds scanpy alone, the spatial option adds scanpy and squidpy, and the multiome option adds mudata and muon.